**Q: Claude Code launches my plugin's stdio MCP server fresh for every tool call and kills it afterward, right?**

No. A stdio server, which is a Model Context Protocol (MCP) server run as a local child process, stays alive for the whole Claude Code session. The plugin-dev mcp-integration reference describes four stages:

1. **Startup:** Claude Code spawns the process using the configured `command` and `args`.
2. **Communication:** Claude Code and the server exchange JSON-RPC messages over stdin and stdout.
3. **Lifecycle:** The process runs for the entire Claude Code session.
4. **Shutdown:** The process is terminated when Claude Code exits.

Termination comes when Claude Code exits, and not when an individual tool call finishes.